**`SDKAuth` in the Zoom plugin's Linux Meeting SDK bot**

`SDKAuth` is the call that authenticates the Zoom Meeting SDK in the Linux bot example of the Zoom plugin, a partner-built Claude plugin in anthropics/knowledge-work-plugins. It is a method of the `IAuthService` returned by `CreateAuthService()`, and it takes an `AuthContext` whose `jwt_token` field holds a JWT generated from the SDK key and secret. After the call, the bot waits for the auth callback.

```cpp
AuthContext authCtx;
authCtx.jwt_token = generateJWT(SDK_KEY, SDK_SECRET);

IAuthService* authService = CreateAuthService();
authService->SDKAuth(authCtx);

// Wait for auth callback...
```